Low, medium, or high risk: one of these three labels is attached to every issue found when an Anthropic marketer self-checks a draft with Claude. The issues include overstated claims, problems with statistical accuracy, and concerns about publicity rights. Suggested fixes come with them, ahead of any formal review ticket going to Legal. The workflow that does this is Anthropic's Marketing Material Self-Review Tool.